**Q: Is the Human Resources plugin for Claude Cowork just a recruiting tool? I mostly do reviews and onboarding, so I skipped it.**

It covers more than recruiting. The Human Resources plugin for Claude Cowork contains 9 skills, and they span five areas: recruiting, onboarding, performance reviews, comp analysis, and org health reporting. Both of your main areas are on that list. The recruiting skills include `/recruiting-pipeline` and `/interview-prep`. A plugin skill is meant as a starting point, so you can customize one with your own practices and expertise. One caveat applies: if your admin manages plugins, the Human Resources plugin may not be available to you yet.